Lower costs and faster results are available to production deployments that are able to swap out Sonnet or Opus, Anthropic said on July 10, 2024. It listed this benefit as "Faster speeds at lower cost" and limited it to cases where the substitution can be made. The replacement model in question is Claude 3 Haiku, fine-tuned on custom training data in Amazon Bedrock.